**Deleting lines that nothing could prove wrong**

A prompt line like "try to do a good job" cannot be shown false by any eval case, yet it consumes tokens and weakens the specific instructions around it. Prompts for a Claude-powered app collect lines of this sort when they are edited repeatedly against an eval and nothing is pruned. Hill-climbing counters the buildup with a step that is repeated each round, the de-fluff pass.